**Q: Claude's daily digest is cluttering our Slack channel. I'm not an admin and I didn't create it, so I guess I have to track someone down to turn it off?**

You can turn it off yourself. Any channel member can disable a scheduled job that Claude Tag runs in a Slack channel, so stopping a noisy routine doesn't require an admin. Name the job you mean:

```text
@Claude disable the daily digest job.
```

If you aren't sure which job it is, ask `@Claude what routines do you have set up in this channel?` first. From inside a thread, send `@Claude !scheduled` instead, since a plain-language question there may leave out some of the channel's routines.